Lena, a freelance developer, keeps a separate prompt file for every writing style her client wants, and the files drift apart with each edit. The orchestrator-workers tutorial in the Claude Cookbook (December 19, 2024, Python) uses one worker template for all styles. An orchestrator LLM supplies a type and description per subtask, and each worker LLM receives this template filled in:

```python
WORKER_PROMPT = """
Generate content based on:
Task: {original_task}
Style: {task_type}
Guidelines: {task_description}
Return your response in this format:
<response>
Your content here, maintaining the specified style and fully addressing requirements.
</response>
"""
```

In the sample run, all three workers had the same original task, a water bottle description. Only `task_type` and `task_description` differed, yet format, length and tone diverged widely: a long structured spec sheet, a short emotional narrative and a sectioned benefits pitch. Lena can maintain one template, bearing in mind that XML parsing can fail when a response doesn't follow the format exactly.